**I took `managed-agents-2026-04-01` for a model name at first. What is it really, and what does sending it get me?**

It's a beta header value, not a model. On Claude Platform, beta headers give you access to experimental features and new model capabilities before they become part of the standard API.

Managed Agents memory stores, which let an agent keep information across sessions, show how this works in practice. They are in beta on every model, and memory store requests need `managed-agents-2026-04-01` on Amazon Bedrock, or `agent-memory-2026-07-22` on the Claude API, Claude Platform on AWS, and Claude Models on Google Cloud (Anthropic managed). Session endpoints use `managed-agents-2026-04-01`.

More headers don't mean more access: on those last three platforms, sending both values on one memory store call returns a 400 error.